When audio callbacks never arrive in a Zoom Video SDK app on Linux, the cause given by the Zoom plugin for Claude is an unconfigured PulseAudio, and its troubleshooting guide points to a PulseAudio Setup page. Running on a headless Linux machine is treated as its own issue, solved with a virtual speaker and a virtual microphone attached to the session context:

```cpp
session_context.virtualAudioSpeaker = new VirtualSpeaker();
session_context.virtualAudioMic = new VirtualMic();
```